**Adding a credential to a vault and seeing which ones it holds**

A developer who wants to add a new credential to a vault, or to see the credentials that a vault already holds, uses one shared path in the beta Claude API for vaults. Creation goes through `POST`, the operation named Create a Credential. Listing goes through `GET`, the operation named List Credentials. Both take the vault's ID in the URL:

```
Create a Credential: POST /v1/vaults/{vault_id}/credentials
List Credentials:    GET  /v1/vaults/{vault_id}/credentials
```